**Claude accounts and tagging Claude in a channel**

Claude Tag does not, by default, require a person to have a Claude account in order to tag Claude in a channel. The organization covers the work. A team member without an account of their own can therefore write a request to `@Claude` in the channel under the default setup.